To take a permission away from Claude Desktop's local Microsoft 365 connector, an administrator removes the consent in Microsoft Entra. The path in the Microsoft Entra admin center is **Enterprise applications**, then the connector's app, then **Permissions**. Editing the connector's configuration is not enough, because Entra's tokens include all scopes that were ever consented for the app and not removed, regardless of the request. Shortening or deleting the `scope` field only reduces what the connector asks for the next time the user signs in.